After a Claude API response stops partway, you may hold an assistant message that closes on a thinking block. You can discard it and retry with a larger `max_tokens`, or keep it and follow it with a `user` message. Sending it as the end of the request isn't accepted, and the result is this 400 `invalid_request_error`:

```text
messages.{i}: The final block in an assistant message cannot be `thinking`.
```